**Encryption key setting for an EFS workspace**

**Encryption key** is the Claude Console setting that attaches a customer-managed key, one from your own key management service, to a Claude Platform workspace using Enterprise Frontier Safeguards (EFS, beta). A key can be selected once it has been created and registered with Anthropic. Attaching it is permanent and turns off some features. On a workspace that already serves traffic, the key can take up to a day to take effect after you save.